**Q: Two small things for our embedded Zoom meeting: I'd love to add my own button to the toolbar, and recolor the indicator for whoever is talking. Where do those go?**

In Zoom Meeting SDK Web Component View, both go in the `customize` object passed to `client.init()`. Custom buttons are entries in the `customize.toolbar.buttons` array, each with `text`, `className` and an `onClick` handler. The active speaker indicator color is set with `strokeColor`, under a key that the partner-built Zoom plugin's Component View skill spells `activeSpaker`:

```javascript
await client.init({
  zoomAppRoot: element,
  customize: {
    toolbar: {
      buttons: [
        {
          text: 'Custom Button',
          className: 'custom-btn',
          onClick: () => {
            console.log('Custom button clicked');
          }
        }
      ]
    },
    activeSpaker: {
      strokeColor: '#00FF00'
    }
  }
});
```